**Q: I'm new to co-browsing, where a support agent sees a customer's form as they fill it in. What does the Zoom plugin's guidance say about how much the agent should see?**

A: The partner-built Zoom plugin's Form Completion Assistant use case covers this under a best practice named "Privacy First". Masking means hiding a field's contents from the agent, and the practice has three parts. First, mask fields by default and unmask them only if absolutely necessary. Second, show clear indicators when fields are masked; the guide's sample loan form does so with a note under the SSN and date of birth inputs saying "This field is hidden from support agents". Third, get consent before starting the co-browsing session.